**Go/no-go assessment: will Claude Managed Agents vaults work with our setup?**

Vaults let a Claude Managed Agents session authenticate to third-party services on behalf of a specific end user. You create a vault for the user, add credentials to it once, and reference the vault by ID at session creation. Your application then runs no secret store of its own and doesn't transmit tokens on every call. Four checks decide whether a given setup can adopt them.

**Platform.** Vaults are in beta, under the header `managed-agents-2026-04-01`, on the Claude API, Claude Platform on AWS, and Claude Models on Google Cloud (Anthropic managed).

**Model.** Your agent's model needs to appear in this table.

| Family | Supported model IDs |
|---|---|
| Fable | claude-fable-5-2, claude-fable-5-1, claude-fable-5 |
| Mythos | claude-mythos-5-2, claude-mythos-5-1, claude-mythos-5, claude-mythos-preview |
| Opus | claude-opus-5-6, claude-opus-5-5, claude-opus-5, claude-opus-4-8, claude-opus-4-7, claude-opus-4-6, claude-opus-4-5-20251101 |
| Sonnet | claude-sonnet-5-6, claude-sonnet-5-5, claude-sonnet-5, claude-sonnet-4-6 |
| Haiku | claude-haiku-5-5, claude-haiku-4-5-20251001 |

**Data retention.** The feature isn't eligible for zero data retention (ZDR), with one exception: self-hosted Managed Agents under Legacy ZDR. Sessions are stateful resources, so their transcripts persist until you delete them.

**Sandbox.** One credential type, `environment_variable`, stores an opaque placeholder in the sandbox and has the real secret substituted when a request leaves (at egress). That type is not yet supported with self-hosted sandboxes. A team that hosts its own sandbox and wants the same behavior can run its own proxy, which replaces placeholder values with the real secrets at egress.